**Q: This is driving me a little crazy. I ask Claude in Outlook to summarize a long thread, I click over to another message while it's working, and it just stops. Do I really have to sit and stare at the one email?**

No, there is a fix for this. When Claude for Outlook stops as you select another email, pin the Claude pane, which keeps Claude open when you switch emails.

The order is what counts here: pin the pane before you send your request. So open the Claude pane, pin it, and only then ask for the thread summary or whatever else you need.